A high school debate coach gets a persuasive paragraph from Claude about city transit spending. He wants his students to use it, but he can't tell which claims rest on real evidence.

Asking for sources is one way to reduce hallucinations, the errors in which an AI model makes something up. The coach can ask Claude, or any other AI, to find sources that back up its claims: "Find sources that support each claim in this paragraph." If Claude has already given sources, the next step is to ask it to check them: "Check that these sources actually support what you said." The second request matters because an AI can cite a research paper that doesn't exist. For material his students will present in competition, the coach should also cross-reference the citations with trusted sources himself.